**Worked example: three Claude usage credit purchases and their expiration dates**

Priya subscribed to Claude Pro through the Play Store. She uses usage credits, the purchased balance that lets paid-plan subscribers continue at standard API rates after reaching included limits. Suppose she makes three purchases.

*November 20, 2026.* In the Claude mobile app, where in-app purchases are available to her, she buys credits and sets a spend limit. This purchase predates December 7, 2026, so these credits don't expire.

*January 15, 2027.* She makes another one-time purchase. It falls after the cutoff, so the general rule applies: expiry comes 12 months after the purchase date, in January 2028. A usage bundle bought that day would follow the same rule.

*March 3, 2027.* Priya wants her balance topped up automatically. Auto-reload does that by purchasing more credits when the balance drops below a threshold she sets, but it is available only on the web, so the mobile app cannot turn it on. She enables it on the web, and a reload is triggered. Automatic purchases get no special treatment; this one generally expires in March 2028. She also keeps a monthly spend limit through "Adjust limit" in Settings > Usage instead of choosing "Set to unlimited," and usage alerts tell her when she nears her credit limits.

Any credits from the second and third purchases that are unused on their expiration dates are removed from her balance. Priya doesn't have to calculate the dates herself: the Usage page in Settings lists them, and Anthropic sends an email before purchased credits expire. Her actual dates could differ, because expiration may vary in certain countries under the Consumer Credit Terms.